The schema that reaches the Claude API is not necessarily the one a TypeScript developer typed. For structured outputs, which make Claude's response follow a JSON schema, the Claude TypeScript SDK transforms a plain schema by default when it goes through `jsonSchemaOutputFormat()`, using the same transformation that `zodOutputFormat()` applies. A developer who wants the schema left alone switches that step off with a second argument, `{ transform: false }`.

```typescript
output_config: {
  format: jsonSchemaOutputFormat(
    {
      type: "object",
      properties: { name: { type: "string" } },
      required: ["name"],
      additionalProperties: false
    } as const,
    { transform: false }
  )
}
```